**Who can view API-created sessions in the self-hosted console?**

*We're demoing an agent next week. A script starts the session using the server API key of our self-hosted Claude Managed Agents server, and I'd like a few colleagues to watch it in the browser.*

Only administrators will see it. A session started with the server API key doesn't appear to other users of the browser console on your server, so have an administrator drive the screen for the demo.

The steps for that administrator are short: open the console on your server, select **Sessions**, and then select the session.

A terminal is another way to follow it. With `ANTHROPIC_BASE_URL` and `ANTHROPIC_API_KEY` set for the server, run this with your own session ID:

```bash
ant beta:sessions connect sesn_011CZkZAtmR3yMPDzynEDxu7
```